As a conversation on the Claude API gets longer, a properly cached loop serves more and more of each prompt from stored content. Turn after turn, the entire earlier prefix comes out of the prompt cache at a reduced rate, which depends on the model in use. The number of tokens served this way on a given request is `usage.cache_read_input_tokens`. Growth in that figure with every turn is the sign of a healthy loop.